**Q: I renamed a group in our identity provider and figured Claude Enterprise would simply pick up the new name. Now that whole team is locked out. What happened?**

A rename in the identity provider (IdP) requires a re-sync on your part. With SCIM provisioning in Claude Enterprise, when the group name in your IdP no longer matches what's configured in Claude.ai, members of that group lose access to the organization until the group mappings are updated. Re-sync the group at Organization settings → Organization and access → User provisioning → SCIM directory sync → Sync. The same step is required each time a group is renamed in the IdP.